Someone on a marketing-automation team discovers a live access token inside a tool description that their campaign agent has been sending for a month. A colleague suggests cleaning it up for new sessions only, since changing `tools` would cost open sessions their earlier reasoning.

The concern comes from preserved thinking on the Claude API, where editing `system` or `tools` invalidates the `thinking` blocks produced after them. It gives way here. A secret, injected text or personal data that must be deleted is removed from `system` and `tools` in running conversations too, and from any message or summary that holds it.

The team then deletes all `thinking` and `redacted_thinking` blocks in those conversations, because each block can repeat the token and its contents cannot be read or edited. Setting `prefix_mismatch_behavior` to `"drop_block"` is not enough, since the blocks would remain in the stored history.